`fold` is the default verdict in the audit step of Anthropic's single-agent-loop-kit, which assigns every agent in a multi-agent system one of five verdicts: `main`, `fold`, `merge:<other>`, `as-tool` or `keep`. It is used when the subagent is a prompt (procedure, domain knowledge) plus some API calls and nothing about its work needs a separate context. A subagent given this verdict becomes a skill, tools, or both, in the main agent.